**My two-model pipeline on the Claude API is cheaper than our old production config. Isn't that proof enough to ship it?**

No, because the old config is the wrong reference point. In an eval-driven cost-reduction search, a multi-model topology (a team of models) has to clear the model×effort frontier from Step 2 of the search order. That frontier comes from walking single-model configurations across model choices and effort levels, measuring cost and score for each. The test for your pipeline is: "does this beat what the effort dial gives for free?" If one model at a different effort level reaches the same score at the same or lower cost, the pipeline has added nothing. Put its cost and score next to the Step 2 results and judge it there.